**Which headers are left for you to supply in an EFS script**

Most header work disappears when an Anthropic SDK drives the Enterprise Frontier Safeguards (EFS, beta) storage setup: the SDK transmits the credential and `anthropic-version` without being asked. One gap remains. A call that connects a bucket to a workspace, or disconnects it, is a workspace request setting `inference_data_privacy`, and the SDK attaches no EFS beta value to it. Your code has to hand over `efs-2026-10-01`. Calls on the External Storage record (Anthropic's entry for the bucket) differ, as the SDK includes `anthropic-beta: efs-2026-10-01` on those automatically.